"Surely admins are exempt?" asks the lead developer of a wedding-seating planner before restricting the team's Claude organization to office addresses. She often works from a train and fears being shut out by her own rule.

Admins aren't exempt from IP allowlisting, which is in beta. Anyone connecting from a disallowed address sees a page titled **Your current network can’t access this organization**, and that includes organization admins on Claude Platform and owners in Claude Enterprise.

There is an optional way back in. In the Claude Console, select **Allow admins to access this settings page from any IP address**. In claude.ai, the checkbox is **Allow owners to access this settings page from any IP address**. Anthropic recommends selecting it to avoid lockout. From an unlisted network, she could then reach only the allowlist settings, not the rest of the organization.